**I figured the fallback discount kicks in automatically once the beta header is on, and that it's one flat rate. True?**

Neither part holds. Fallback credit on the Claude API (beta, `fallback-credit-2026-07-01`) applies when the retry on another model sends the refusal's token as `fallback_credit_token`. In Python:

```python
response = client.beta.messages.create(
    model="claude-opus-4-8",
    max_tokens=1024,
    cache_control={"type": "ephemeral"},
    messages=messages,
    fallback_credit_token=token,
    betas=["fallback-credit-2026-07-01"],
)
```

Here `token` comes from `stop_details.fallback_credit_token` on the refused response. With it, the retry is billed at cache read prices. Those prices differ by model, so no single figure covers every case. A retry that leaves the token out gives up the credit and goes through at the normal price, even with the header set.